How long should a meeting listener wait before trying again after its connection drops? Amara, a hobbyist capturing transcripts of her book club's Zoom meetings, wants a sensible rule. The Zoom plugin's RTMS (Real-Time Media Streams) bot example, in Anthropic's knowledge-work-plugins repository, uses exponential backoff, meaning the wait doubles with each attempt. Its code comment gives the sequence as 2s, 4s, 8s and onward.

```javascript
// Exponential backoff: 2s, 4s, 8s...
const delay = this.config.reconnect_base_delay_ms
              * Math.pow(2, this.reconnectionAttempt - 1);

await sleep(delay);

try {
    await this.connect();
    console.log('[RECONNECT] Successfully reconnected');
    this.reconnectionAttempt = 0;  // Reset counter
} catch (error) {
    console.error('[RECONNECT] Failed:', error.message);
}
```

The counter is increased before the delay is computed, so the first attempt waits exactly `reconnect_base_delay_ms`. After a successful reconnect, `reconnectionAttempt` returns to 0, so Amara's next disconnection starts again from the shortest wait.